`configs` in an `agent_toolset_20260401` entry can disable the two web tools of a Claude Managed Agents agent, `web_fetch` and `web_search`, while `default_config` keeps the remaining built-in tools enabled. Flip `enabled` to true for these tools only when the job as described needs the web. General-purpose or open-ended jobs keep them off, and the user is told how to switch them on. In Python:

```python
tools=[
    {
        "type": "agent_toolset_20260401",
        "default_config": {"enabled": True, "permission_policy": {"type": "auto"}},
        "configs": [
            {"name": "web_fetch", "enabled": False},
            {"name": "web_search", "enabled": False},
        ],
    },
]
```